Configuring a consultant model does not guarantee that an agent will call it or that results will improve. On September 20, 2026, Anthropic ran the Chartography chart-reading benchmark six times with Claude Opus 5.5 at `low` effort, with server-side fallback turned off and every tool call judged by a safety classifier. Working solo, the model posted 70, 68 and 68. With help available, it posted 59, 63 and 63 and asked for that help on just 1 of 300 tasks. The help it left idle was Claude Fable 5.1, set up as the Claude Managed Agents advisor.